Counsel for a diagnostics startup has found little earlier published work to use against an asserted patent. She asks what other weaknesses a draft chart might raise.

In invalidity mode, Step 6 of the `/claim-chart` skill (litigation-legal plugin, Anthropic's claude-for-legal repository) tells Claude to flag several grounds beyond §102 and §103. For §101 it cites *Alice Corp. Pty. Ltd. v. CLS Bank Int'l*, 573 U.S. 208 (2014) and *Mayo Collaborative Servs. v. Prometheus Labs., Inc.*, 566 U.S. 66 (2012). For §112 ¶ 1, covering written description and enablement, it cites *Amgen Inc. v. Sanofi*, 598 U.S. 594 (2023). Definiteness under §112 ¶ 2 rests on *Nautilus, Inc. v. Biosig Instruments, Inc.*, 572 U.S. 898 (2014), and §112 ¶ 6 concerns means-plus-function structure. Unenforceability grounds, namely inequitable conduct, prosecution laches and assignor/licensee estoppel, are marked as attorney-only flags.